# Four questions about finished, cut-off and invalid Claude API output

**My code received text from the Messages API. How does it know whether Claude was done?**

Read `stop_reason` on the response. That field records why the model stopped generating, and it holds one of seven values: `end_turn`, `max_tokens`, `stop_sequence`, `tool_use`, `pause_turn`, `refusal` or `schema_enforcement_failed`. A response in which Claude reached the natural end of what it had to say carries `end_turn`.

**The answer breaks off in the middle of a sentence. What happened?**

Look for `max_tokens`. This value shares its name with the request parameter, and it means that the output ran into the limit that the request set. Two remedies exist: raise `max_tokens`, or use streaming.

**Is `stop_sequence` the same thing as `end_turn`?**

No. With `end_turn`, Claude finished on its own. With `stop_sequence`, generation ended because it hit a custom stop sequence.

**I supplied a schema and got `schema_enforcement_failed`. Can I salvage part of the output?**

Do not try. The value reports that the output never matched your schema. Throw the output away, and run no tools from that response.

This TypeScript SDK (`@anthropic-ai/sdk`) snippet puts the four answers together:

```typescript
const response = await client.messages.create({
  model: "claude-opus-5-6",
  max_tokens: 16000,
  messages: [{ role: "user", content: "Explain binary search." }],
});

switch (response.stop_reason) {
  case "end_turn":
    console.log("Finished naturally");
    break;
  case "stop_sequence":
    console.log("Reached a custom stop sequence");
    break;
  case "max_tokens":
    console.log("Cut off: increase max_tokens or stream");
    break;
  case "schema_enforcement_failed":
    console.log("Discard the output and run no tools");
    break;
}
```